Priya, a backend developer, leaves a long database migration running in Claude Code with a live remote link to the session. One afternoon the link drops, although her network is fine, and she wonders what her sign-in has to do with it.

The link is Claude Code's Remote Control, and it depends on her login. Claude Code runs the connection on short-lived credentials, which it obtains and renews using her saved claude.ai login. If claude.ai stops accepting that login, or no saved login is left, Claude Code stops Remote Control and needs her to sign in again. Either failure can happen while Claude Code is still connecting, or later, when it renews the credentials.

Priya runs `/login` to sign in, then `/remote-control` to reconnect. If her message ends with `run /login to restore Remote Control`, signing in is enough.